**What a `Notification` hook returns in the Claude Agent SDK**

`Notification` hooks in the Claude Agent SDK receive system notifications from the agent, and they do not modify the agent's behavior. A hook is a callback function that the SDK runs when an agent event occurs. Because a `Notification` callback has nothing to decide, it does its work, such as logging the notification's `message`, and returns an empty object. This applies in both the TypeScript and Python SDKs. In TypeScript:

```typescript
const notificationHandler: HookCallback = async (input, toolUseID, { signal }) => {
  const notification = input as NotificationHookInput;
  console.log(notification.message);
  return {};
};
```